Thinking blocks should stay in the assistant turns that you send back to a Claude model with preserved thinking, such as Claude Haiku 5.5 or Claude Opus 5.5. Dropping them can fail the request or cost more output tokens, so return each assistant turn exactly as it arrived. There is one exception: turns kept after a compaction's summary follow their own rules on when their thinking goes back and when it is removed.